BYOS (Bring Your Own Storage), the Zoom Video SDK feature that saves cloud recordings directly to a customer's Amazon S3 bucket, has three key benefits according to the `build-zoom-video-sdk-app` skill in the partner-built Zoom plugin for Claude. Download bandwidth costs are zero. Storage is direct and happens during recording. Setup is config-only, so no webhook code or download code is needed.